Version 1.94.0 or later is what VS Code should be running when you troubleshoot a Claude Code extension whose Claude icon doesn't show in the editor's top right corner or the Activity Bar. The number refers to VS Code itself, not to the extension. To confirm it, open the **About** dialog in VS Code and read the version there.